Searching for a task, creating a project, or updating a space in an Astravue workspace can be done directly from Claude. The Claude marketplace plugin that provides this access is the Astravue App, whose listing says users can "search, create, and update tasks, projects, and spaces" in their own Astravue workspace.